**Q: A Claude tier misses the price bar across the whole error band. Enough to pull it out of the grid?**

Not yet. Moving a tier from the model × effort grid to the above-grid extension, the slot outside the grid that is probed only on a trigger, needs overdetermined evidence. The price failure is one condition. The other is that no measured or reported token-economy evidence suggests the tier closes the gap in this workload's regime.

Smarter tiers spend fewer tokens per task, which can offset higher token prices. How many fewer depends on the regime and on the pair of models, and the economies measured so far are single-draw readings. Use them for direction, not magnitude. If such evidence points toward closing the gap, the tier stays.